Tired of approving every step, the developer of a genealogy research service handed the decisions to the server and deleted her approval code. Most record lookups now run straight through, but one session is stuck waiting on a file operation.

She set her Claude Managed Agents (beta) tools to the `auto` permission policy, `{"type": "auto"}`, under which the server evaluates each call and can allow it, deny it, or ask. When the server reaches no determination, the call evaluates to `ask` and waits just as it would under `always_ask`. Its tool-use event shows `evaluated_permission` as `"ask"` and this `evaluation`:

```json
{"type": "auto", "evaluated_permission": {"type": "ask", "reason_code": "indeterminate"}}
```

The approval code needs to come back. For each such call, send a `user.tool_confirmation` event with the tool-use event's ID as `tool_use_id` and a `result` of `"allow"` or `"deny"`.